**Q: I assumed the claim-chart skill was for patent cases only. I handle commercial disputes, so is it no use to me?**

That assumption is mistaken. The `/claim-chart` skill in Anthropic's claude-for-legal repository has a second mode, the civil element chart, selected with `--civil`. It maps the elements of a cause of action, or of an affirmative defense, against the evidence. Two outputs matter most. One is a chart showing which evidence goes with which element. The other is a gap list that tells the attorney what is missing. To run this mode, the skill requires the cause of action or defense and the side you represent.